Reliability comes first in one Android plan for embedding Zoom meetings: begin on the default UI, and only later phase in custom UI to get constrained controls and guided workflows. That sequence is what the partner-built Zoom plugin for Claude recommends in its Android Meeting SDK scenario named the branded healthcare consult, listed as Scenario 2 among the skill's high-level scenarios.